**Briefing: Claude Academy enrollments in the Admin API**

Anthropic announced in the Claude changelog, under the heading "Admin API now returns Claude Academy enrollments", that eligible Claude Enterprise organizations can now read Claude Academy enrollment data through the Admin API. The data covers the organization's current members and includes their enrollments, their status, and their completion dates. It is limited to courses that count toward the organization.

The change adds one endpoint, and that endpoint is read-only:

```
GET /v1/organizations/academy/enrollments
```

An organization's own software can call it to retrieve enrollment records. The records are nearly the same as the ones that people with analytics access can already see and download on Claude Academy's Org reports page. The match is close but not described as exact, so the endpoint and the Org reports page should not be treated as identical.

Availability is tied to the plan. Anthropic lists the feature as generally available on Enterprise plans, with the condition that the organization is eligible. The changelog entry files it under the "IT and admins" department and the Enterprise account type.

Three limits define the scope for anyone planning to use it. The people covered are current members. The courses covered are those that count toward the organization. The access granted is reading only.